**Creating, finding and deleting external key configs (Claude API)**

An organization working with external key configs in the Claude API has an endpoint for each basic task. Making a new config, which the caller's organization then owns, is Create External Key: `POST /v1/organizations/external_keys`. Seeing the configs in the organization is List External Keys: `GET /v1/organizations/external_keys`. Fetching one by its ID is Get External Key: `GET /v1/organizations/external_keys/{external_key_id}`. Removing one is Delete External Key: `DELETE /v1/organizations/external_keys/{external_key_id}`.